When `pip install` fails inside a sandbox of self-hosted Claude Managed Agents on Kubernetes, and `curl` to a website fails too, check whether the sandbox network mode is `closed`. Those failures are expected there, as the mode is meant for commands that need no network. Opening the whole internet takes `publicInternet`, which also lets sandbox code send out any data it can read. Reserve it for agents that deal with no sensitive data and no untrusted content. The setting in `cma-values.yaml` that holds either value is `egress.mode`.